Six tools let Claude browse the docs for Adobe's React Spectrum component library. Three have names that refer to documentation pages: `list_s2_pages`, `get_s2_page_info` and `get_s2_page`. Two are searches, `search_s2_icons` and `search_s2_illustrations`. The sixth is `get_style_macro_property_values`. All six belong to React Spectrum (S2), a plugin listed in the Claude marketplace on claude.com.